Before deploying a rule that permits Claude Code plugin catalogs by server name, a DevOps engineer named Farah wants to predict which of her colleagues' catalogs will pass.

The rule is a `hostPattern` entry, a regex on the marketplace host, in the managed-only `strictKnownMarketplaces` allowlist:

```json
{ "source": "hostPattern", "hostPattern": "^git\\.example\\.com$" }
```

Claude Code finds the host according to the source type. It matches `github` sources against `github.com` and takes the hostname from `url` sources. For `git` sources, a URL with a scheme such as `https://` or `ssh://` supplies its hostname. An SSH address without a scheme, like `git@git.example.com:tools/plugins.git`, supplies the host between `@` and `:`, so it passes Farah's pattern. Any other schemeless git form has no host and doesn't match. `file` and `directory` sources have no host either and never match a `hostPattern` entry.